`build:srt-proxy` and `build:srt-proxy-node` are the two build scripts for `srt-proxy`, the standalone HTTP proxy in Anthropic's Sandbox Runtime (srt). Both are run with `bun run`. The first compiles a single executable, in which autoloading of `.env`, `bunfig.toml`, `tsconfig.json` and `package.json` is off. The second produces a single-file bundle for Node.

```sh
bun run build:srt-proxy
bun run build:srt-proxy-node
```